Finding the right sample by putting it into everyday words is one of the things Splice offers to music creators through Claude. The natural-language search runs against Splice's sample catalog. In the Splice MCP Server, listed on the Claude marketplace, this feature is named Describe a Sound, and it carries a Beta label.